Before trusting an agent with the Sunday catalogue preview for an online antiques auction, its developer wants to see one real result today. The plan so far is to set the schedule to fire in two minutes and restore it afterwards.

Claude Managed Agents (beta header `managed-agents-2026-04-01`, set automatically by the SDK) offers a manual run instead. For a scheduled deployment, the cron-driven job that creates agent sessions, a manual run creates a session immediately. It works while the deployment is paused, so the schedule can stay off during testing. In Python:

```python
client.beta.deployments.pause(deployment.id)
client.beta.deployments.run(deployment.id)
# satisfied with the result:
client.beta.deployments.unpause(deployment.id)
```

The HTTP form is `POST /v1/deployments/{deployment_id}/run`. The run record it writes has `trigger_context.type: "manual"`, while scheduled firings show `"schedule"`, so tests are easy to tell apart later. Manual runs emit no `deployment_run.*` webhook events, so they won't exercise a handler for those events.